**Our Go service creates a fresh agent for each request and then starts a Claude Managed Agents session on it. A colleague says that's wasteful. How should the session call look?**

Your colleague is right: agents are persistent, so create one during setup, store its ID, and keep `Beta.Agents.New` out of the request path. Each session then refers to the existing agent and to an environment by ID. In the Anthropic Go SDK:

```go
session, err := client.Beta.Sessions.New(ctx, anthropic.BetaSessionNewParams{
    Agent: anthropic.BetaSessionNewParamsAgentUnion{
        OfString: anthropic.String(agent.ID),
    },
    EnvironmentID: environment.ID,
})
```

`Agent` is a union whose `OfString` variant takes the ID, whereas `EnvironmentID` takes the `env_...` ID directly. When you need a specific agent version, use the typed `OfBetaManagedAgentsAgent` variant, which Go SDK 2.16.0 and earlier name `OfBetaManagedAgentsAgents`.